An administrator wants everyone in a facilities office to query the internal work-order system from Claude. The system accepts a secret token with each request, and he pictures pasting it once into a central server that will make the calls for the whole office.

Claude for Government covers the goal with an administrator-added connector, but the token does not stay in one central place. The bearer header that he enters for the connector on the Config page is delivered to each user's desktop. This matches how the calls are made: Claude Desktop calls an administrator-added connector's endpoint directly from the user's device, outside the sandbox virtual machine, and through the system proxy where one is configured. When he chooses which token to enter in the bearer header, he is choosing a credential that each user's desktop will receive.